**Self-test: which cache level does each tool touch?**

On the Claude API, prompt caching keeps a prefix made of three levels in a fixed order: tool definitions (`tools`), the system prompt (`system`) and the conversation (`messages`). A change invalidates its own level and every later one. For each scenario, name what is invalidated before reading the answer.

**1. A documentation bot has web fetch disabled for five turns and enables it on the sixth.**
The system and messages caches are invalidated. Disabling web fetch again on a later turn has the same effect, and toggling web search behaves identically.

**2. A browser use agent has been sending screenshots, and the developer strips all of them from the next request.**
The messages cache is affected. For browser use, as for computer use, the presence of screenshots matters at that level, because switching images between present and absent invalidates the messages cache.

**3. A writing assistant calls the text editor tool on every turn, and its tool definitions never change.**
No tool-specific invalidation occurs. The text editor counts as a standard client tool, with no caching interaction that sets it apart.

**4. A tutoring agent uses the memory tool, and a teammate asks what extra caching rule applies to it.**
There is no extra rule. Memory belongs to the same group as the text editor: a standard client tool that the cache treats in the ordinary way.

**5. The tutoring agent's developer rewrites the `description` of one custom tool in mid-conversation.**
Everything is invalidated: tools, system and messages. On models with preserved thinking, the edit also invalidates the thinking blocks after it, and a request that returns them can fail with a 400 error.